**Q: I'm a first-year analyst, and we're about to ask buyers for first-round indications. What does Anthropic's process-letter skill say they should send back?**

A: That first-round submission is the indication of interest (IOI), and the process-letter skill in the Investment Banking plugin (anthropics/financial-services) lists seven things for it to include. The buyer should give a proposed valuation range, expressed as enterprise value, and the form of consideration (cash, stock, earnout, rollover). It should state financing sources and certainty, key due diligence requirements and an indicative timeline to close. Any conditions or contingencies belong there too, along with a brief description of the buyer and its strategic rationale. These items fill the letter's IOI Requirements section.